`event.type` identifies which kind of event a Claude Messages API stream has delivered, and six types make up the set. Three describe the message as a whole: `message_start`, `message_delta` and `message_stop`. Three describe individual content blocks: `content_block_start`, `content_block_delta` and `content_block_stop`. With the TypeScript SDK, the types can be observed by looping over a `stream` from `client.messages.stream({...})`.

```typescript
for await (const event of stream) {
  console.log(event.type);
}
```